`"jwks": { "type": "discovery" }` puts an Anthropic federation issuer in discovery mode, and it is the setting to use when registering Microsoft Entra ID for Workload Identity Federation with the Claude API. Discovery mode fits because Entra publishes an OpenID Connect (OIDC) discovery document at the tenant-specific issuer URL. An issuer record covers a single tenant, so every Entra tenant being federated gets a record of its own.

```json
{
  "jwks": { "type": "discovery" }
}
```